Priya leads a small web team at a logistics firm, and before anyone installs an add-on for Claude she wants to know who built it and whether that maker is who it claims to be. A developer on her team has asked to add help for the DevExtreme UI components they already use.

The item in question is Dx Devextreme, a plugin in the Claude marketplace. DevExpress makes it, and it is listed under two categories, Engineering and Code. Its developer tier is Verified. On the marketplace, Verified plugins come from developers whose identity Anthropic has verified, so the label tells Priya that Anthropic has confirmed who the developer is. The listing offers an Add to Claude button for adding the plugin.